A fintech reporter is writing about executives who left large digital finance companies to start AI ventures, and he needs an example with a clear origin story. Nevis, an AI platform for wealth management, fits. Its three founders are Mark Swan (CEO), Philipp Burda (CPO) and Ivan Chalov (COO), all former executives at Revolut. At Revolut, Burda led AI initiatives and observed how large language models could automate middle- and back-office operations in financial services. According to Anthropic's case study on Nevis, the three left to build the company around one belief: AI will transform the part of financial services that carries the heaviest administrative burden and the greatest upside potential for automation. Nevis now runs its core workflows on Claude.